**`/schedule` and the GitHub connection note in Claude Code**

The `/schedule` command in Claude Code creates a cloud scheduled task. When your Claude account has no GitHub account connected, or the connection expired, the message "GitHub isn't connected to your Claude account" shows up during creation as a setup note that names the repository. The note doesn't prevent the task from being created. This differs from commands such as `/autofix-pr`, where the same message comes with a refused launch.